**Q: Price of fast mode on Opus 4.8?**

When Anthropic announced it on May 28, 2026, fast mode for Claude Opus 4.8 cost $10 per million input tokens and $50 per million output tokens. Fast mode runs Claude Opus 4.8 at 2.5 times its normal speed.

Anthropic described that price as three times less expensive than fast mode was on earlier models, and also phrased it as a third of what fast mode cost on those models. At the announced rates, a workload of 1 million input tokens and 200,000 output tokens comes to $20: $10 for input and $10 for output. The feature was then a research preview, offered only on the Claude API.